The NetSuite connector in Claude Cowork pulls actuals straight from the general ledger (GL). In the workflow that builds headline, drivers and outlook slides from a variance workbook, it is optional: its use is for the case where no workbook exists yet. Like other Cowork connectors, it is set up under Customize → Connectors.